**Inheriting a plugin with the older layout**

A support engineer takes over a Claude Code plugin that a former colleague wrote. Its actions all sit in a `commands/` folder, and she needs to add one more.

The `/plugin-dev:create-plugin` command in the plugin-dev plugin states the rule: "Prefer `skills/<name>/SKILL.md` for new plugins. Use `commands/` only when maintaining an existing plugin that already uses this layout." Her plugin fits that exception, though Claude follows the legacy steps only if she explicitly requests the format.

Claude then loads the command-development skill and writes each command as markdown with frontmatter. A legacy command file should have:

- a clear description and argument-hint
- the minimal necessary allowed-tools
- instructions written for Claude, not to the user
- usage examples and tips

A plugin she starts from scratch would use `skills/<name>/SKILL.md` instead.